**Q: The transfer of `~/tunnel-logs.txt` to our secure server is crawling, and the Owner says the compromised MCP tunnel is archived. Finish the copy first?**

**A:** No, stop the stack now. In the Claude Enterprise MCP tunnel compromise response, the tunnel stack is stopped as soon as the tunnel is archived, and copying logs must not hold that up. The copy is still required: each saved log file can hold sensitive data and belongs on a safe system. Run the stop commands for your Helm or Docker Compose install, then immediately copy any log file that hasn't been copied, including the files for further installs or projects.